Views of an organization's data by people at Anthropic leave a trail that the organization can read for itself on Claude Platform. The trail appears in the Activity Feed of the Compliance API, where each covered view shows up as an event of type `anthropic_access`. Access Transparency is the feature that generates these events. Some data in an organization lies outside its coverage, and access to that data is not part of the record.